An engineer at a recipe-app startup pasted deployment settings into a shared chat, and the paste included the credential for the MCP tunnel that carries Claude's requests to their MCP servers. An Owner opens the tunnel's page in claude.ai, finds the credential labeled **Beta token**, and looks in vain for a way to cancel it.

On a research preview MCP tunnel in Claude Enterprise, the Beta token has no **Revoke** option. That differs from setup tokens and connect tokens, which are revoked from a three-dot menu. When a Beta token could be exposed, an Owner (Owner or Primary Owner) does two things: rotates the token, and contacts the organization's Anthropic account team.

Rotation disconnects the tunnel clients that use the token, so the Owner should tell the engineer who runs the tunnel stack to expect that. The tunnel's page is under **Organization settings > Tunnels**.